An administrator at an engineering consultancy ran the move from standalone Claude Design (claude.ai/design) to Claude, then heard that most staff couldn't find the company templates. He switched on Organization-wide sharing afterward, and nothing changed.

The state of that setting during the move is what counts. If Organization-wide sharing is off while things move, they arrive shared only with their owner and the people added by name. Turning it on later doesn't share them. The reverse also holds: a design system that moved while the setting was on stays shared after the setting is turned off, until someone who manages it stops sharing it.

To fix his case, an Owner or Primary Owner can share the design system in Claude. An Owner who didn't create it must first be invited by its creator in the Share dialog at the highest access level.